Opting in to a feature that the Claude API offers for trial and early feedback changes an ordinary Python message call in two places. The request has to name the feature, which you do by listing its beta header. It also goes through a different part of the client, `client.beta.messages.create` instead of `client.messages.create`. In the Anthropic Python SDK these pieces are the `betas` field and the `beta` property, which covers most beta API features. The example uses the context editing header.

```python
from anthropic import Anthropic

client = Anthropic()

response = client.beta.messages.create(
    betas=["context-management-2025-06-27"],
    model="claude-opus-5-6",
    max_tokens=1024,
    messages=[{"role": "user", "content": "Suggest a name for a bakery."}],
)
```